**`~/.claude/output-styles/code-reviewer.md`**

This file defines a code-review output style for Claude Code, meaning a saved set of instructions that changes Claude's role, tone, and format. Its place in the user-level directory makes it available across projects. Frontmatter between the `---` lines sets `name`, `description`, and `keep-coding-instructions: true`, which retains Claude Code's software engineering instructions in sessions on the full system prompt. The prompt text comes after:

```markdown
---
name: Code Reviewer
description: Thorough code review assistant
keep-coding-instructions: true
---

You are an expert code reviewer.

For every code submission:
1. Check for bugs and security issues
2. Evaluate performance
3. Suggest improvements
4. Rate code quality (1-10)
```